**Is it true the participant part of Zoom's CRC API is just one read call?**

Yes. The Participant tag of the Zoom Conference Room Connector (CRC) API contains a single operation, according to the Zoom plugin's reference in Anthropic's knowledge-work-plugins repository:

```
GET /crc/participant_identifier_code
```

This call gets the participant identifier code, and its operation ID is `get_participant_identifier_code`. The path has no placeholder such as a device ID or connector ID, and the reference lists no POST, PATCH or DELETE for it. With one operation, Participant is the smallest of the API's five tags, and its operation ID is the only one of the 20 written in lowercase with underscores.